**Why Claude's code cannot open a file on your machine**

A CSV file sitting on a developer's machine is out of reach for the Python that Claude runs through the Messages API. The reason is location: Claude's code runs on Anthropic's side, while the file is still local. Until the file has been uploaded through the Files API and referenced by its file ID in a `container_upload` block, the code has nothing to open. The remote environment that must receive the file is the container of the code execution tool.